Whether Anthropic has checked who built a plugin shows up in the Claude marketplace as a developer tier. The tier labelled Verified marks plugins whose developers have had their identity verified by Anthropic. Among the plugins carrying this label is one from the developer "system operator" that offers surf forecasts, tides, spots and surf schools: Supersurf.